An hourly indexing job that releases all its Claude API calls at the top of the hour can run into a ramp limit, which restricts how quickly token usage on a model may grow. The better design begins at a low rate and spaces requests evenly. If a ramp limit 429 still comes back, the job should pause before retrying, and the shortest acceptable pause is the number of seconds given in the `retry-after` header.